**Glossary: terms behind advisor-related 400 errors in the Claude API**

These entries concern the advisor tool (beta `advisor-tool-2026-03-01`), which lets the model handling a request consult another model.

**`advisor_tool_result` block.** The response block that holds the outcome of a consultation. Such blocks may remain in the history after the advisor has been taken out of `tools`. They raise no error as long as the request still sends the advisor beta header, and on that turn the model cannot call the advisor. The two exceptions that still produce a 400 are a pending call and invalidated thinking blocks.

**Pending advisor call.** The state after `pause_turn`, or when `tool_use` appears in the same turn. A request sent during this state without the advisor tool is rejected with a 400.

**Edit to `tools`.** For the advisor, any of three actions: removing it, giving it a different `model`, or altering its `caching`. Each one invalidates the thinking blocks that the conversation already contains.

**History-editing check.** The check that makes such an edit return a 400. All accounts are subject to it on Claude Opus 5.6, Claude Sonnet 5.6, Claude Fable 5.2 and Claude Mythos 5.2.

**`"drop_block"`.** The value of `thinking.block_binding.prefix_mismatch_behavior` that keeps an edited request from failing the history-editing check. It belongs to the beta `thinking-binding-controls-2026-08-01`. Sending it once is not enough: it must appear on the request that makes the edit and on all requests that follow.

**Safe practice.** Choose `caching` a single time, and reserve advisor changes or removal for conversations that are just starting.